Enterprise Frontier Safeguards overrides what the Claude Console may say about **Safety Case and Transcript storage**, the setting that decides where Anthropic sends Transcripts and Safety Cases for your team. The Console might mark it optional, but this Claude Platform on AWS beta requires a bucket there. With the setting empty, your save might fail, or Anthropic Human Review (review by a small, specialized Anthropic team) might remain on. Contact your Anthropic account team before saving if the setting isn't shown.